GEPA is a published prompt-evolution technique. According to League CEO Dan Galperin, Claude arrived at an approach matching GEPA during the early exploration for League's prompt-rewriting system, a session with Fable running parallel agents, even though nobody had pointed it to the technique. Galperin said Claude then ran the check that confirmed the two were the same. League, a healthcare software company, was building the system to rewrite the prompts of poorly scoring AI agents automatically.